An agency's campaign operations specialist wants to copy a client's campaign, get an estimate for it, launch it, and find out why an earlier launch produced errors. The client's account is with Eulerian Technologies.

These tasks fall under Activation in the Eulerian Marketing Platform MCP, which connects Claude to a Eulerian account. Its Claude marketplace listing says Claude can deploy and monitor server-to-server (S2S) and tag management system (TMS) activations, clone and estimate campaigns, and troubleshoot activation errors. The listed activation tools are:

```
mcp_activation_s2s
mcp_activation_s2s_estimate
mcp_activation_s2s_order
mcp_activation_tms
mcp_activation_tms_estimate
mcp_activation_tms_order
mcp_activation_runtimeerror
```

Three of the names refer to S2S, three to TMS, and one to runtime errors. The specialist makes each request to Claude in plain English.